**Briefing for developers: what changed for Code sessions in Claude Desktop**

Two releases altered how Code sessions begin under Claude Desktop's managed configuration, the settings that an organization's administrator deploys.

*Where does a session on an SSH host open?* Release v20.12914.0 (2026-12-31) let an administrator add `startDirectory` to an `sshConfigs` entry. It names the folder on the host where new Code sessions start, and it begins with `/` or `~/`. If a session doesn't open there, check the app version, because older versions ignore the field.

*How does an SSH host reach Claude?* For organizations that use Claude Models on Google Cloud, the same release made the app give hosts in `sshHostAllowlist` a short-lived token from the user's Google sign-in. The token is good only for Claude. No token is sent if `inferenceVertexOAuthScopes` allows more than that.

*In which permission mode does a session start?* Release v20.24353.0 (2027-01-05) added Claude Opus 4.6 and Sonnet 4.6 to the models whose new Code sessions start in Auto mode. Setting `autoModeEnabled` to `false` prevents it.

*Which plugins run?* With v20.12914.0, most plugins from marketplaces that users add in the Claude tab also ran in Code sessions on the computer. Either of two conditions stops this: `userPluginMarketplacesEnabled` is `false`, or Claude Code's managed settings list allowed or blocked marketplaces.

*Why is "Sync automatically" off for a marketplace that I added?* Release v20.12914.0 kept it off for user-added marketplaces in the Claude tab when `disableAutoUpdates` is `true`. The key `disableNonessentialTelemetry` had the same effect.